**Q: How would I word a request so Claude Cowork checks weekly for a fresh Workday export and reconciles headcount?**

Assuming you've saved your reconciliation as a skill named `/headcount-recon`, Claude Academy's sample prompt is:

```
Set up a scheduled task for every Monday at 9am: if a new Workday export is in FY26-Close/Headcount, run /headcount-recon on that export, the FY26 plan, and the payroll register, and write the by-cost-center recon there.
```

The resulting task runs every Monday at 9:00am, ties the roster, plan and payroll register by cost center, and writes the categorized list of differences to the close folder. For a folder on your computer, keep the machine on and awake with the Claude desktop app open, since Claude needs that to access it.